**Q: I'm honestly a mixed bag. I'd say I want to be drilled, but I also freeze up when pushed. If I tell the law-student plugin both during setup, I assume it just quietly picks one for me?**

No, it is supposed to ask you. In Anthropic's claude-for-legal repository, the law-student plugin's cold-start-interview skill has Claude re-read your answers before saving your profile, and your case is nearly the example it gives: a student who says they are a "drill-me" learner but also "I panic under pressure." Drill-me means Claude asks and pushes back without giving the answer, while explain-to-me means it explains first and then tests. On finding such a contradiction, Claude is told to surface both answers and ask which governs your default learning style.